Suppose a script adds a long set of plugins to a Claude Tag Bundle and the call fails with a temporary-looking server error. Fetch the Bundle's plugin list to see what was saved, then send smaller batches. A batch replaces the whole list, so it has to contain the plugins already there along with a few new ones. Use exponential backoff between attempts and stop after a limited number, since the cause may persist. This is the procedure for status `503` in the Claude Tag API (beta, Claude Enterprise only). A `503` on repositories calls for the same reread and limited retries.